**`view` set to `full` on memory store list operations**

The `view` parameter (`BetaManagedAgentsMemoryView`) in the beta Claude API for memory stores on Amazon Bedrock determines whether a `memory` or `memory_version` in a response includes its `content`. Setting `view` to `full` also affects paging: list operations then return at most 20 items per page. List operations default to `basic`, so `full` applies to a list request when the caller asks for it. Retrieve operations use `full` by default.